Claude Opus 5.5 at `high` effort, acting as executor (the model that does the task) with Claude Fable 5.1 as advisor (the model it consults), scored 90.1% on Anthropic's internal agentic-coding benchmark. Each attempt cost $2.92 USD. The runs took place September 19 to 20, 2026, with five attempts per task and the released Claude Fable 5.1. Set against Claude Opus 5.5 alone at `medium`, its default effort, the pairing gained 3.5 points and cost about 3.5 times as much.